To work out which of the two Google Cloud offerings of Claude a codebase uses, check the request host and the SDK client name. A host with `aiplatform` in it, such as `aiplatform.googleapis.com`, or a client with `Vertex` in its name (lowercase `vertex` in Go), points to Google-operated Vertex AI. Requests to `claude.googleapis.com`, or a client named with `GoogleCloud` (lowercase `googlecloud` in Go), point to Claude Models on Google Cloud (Anthropic managed).